To trade an identity provider's JWT for a short-lived Anthropic token, a workload must tell Claude Platform four things: which grant it uses, what the JWT is, which federation rule to evaluate, and which Anthropic organization it belongs to. In Workload Identity Federation, these map to mandatory fields in the JSON body of `POST /v1/oauth/token`. The organization's UUID goes in `organization_id`, and the rule's ID, which starts with `fdrl_`, goes in `federation_rule_id`. The OIDC JWT itself is the `assertion`. The grant never varies:

```json
"grant_type": "urn:ietf:params:oauth:grant-type:jwt-bearer"
```